A developer at a retail chain must change store phone hours on Zoom Phone before the holidays. Last year a bulk update went wrong and nobody could restore the earlier configuration, so he wants a safer procedure.

The phone skill reference of the Zoom Plugin, a partner-built Claude plugin in the anthropics/knowledge-work-plugins repository, recommends five steps for changing call handling settings:

1. Read the current settings snapshot with `GET /phone/extension/{extensionId}/call_handling/settings`.
2. Build small, typed patch payloads by subsetting, meaning one piece of configuration such as `custom_hours` or `holiday`.
3. Update business, closed and holiday hours independently.
4. Validate that external phone numbers follow E.164 formatting.
5. Store the previous settings for rollback.

The fifth step addresses his problem directly. With the earlier settings saved, a bad update to a store's extension can be rolled back.